**Connector use while Chat and Cowork unified was turned on**

When members had Chat and Cowork unified turned on, their connector use is described by dedicated types in the beta organization Analytics API of the Claude API. Use in Cowork sessions falls under `BetaAnalyticsConnectorChatCoworkUnifiedSessionsMetrics`, while use in chat conversations falls under `BetaAnalyticsConnectorChatCoworkUnifiedChatMetrics`. A connector's single day, with `sessions` for Cowork sessions and `chat` for chat conversations, is held in `BetaAnalyticsConnectorChatCoworkUnifiedMetrics`.

```
BetaAnalyticsConnectorChatCoworkUnifiedMetrics object
```